**Found `claude-2.0`, `claude-2.1` and `claude-3-sonnet-20240229` in an ancient repo**

*Doing some archaeology on a prototype that called the Claude API. It mentions all three of these. Can I just replace them with one model, or does Anthropic suggest different ones?*

Anthropic's recommendations split two ways, even though the models left together. Claude 2, Claude 2.1 and Claude Sonnet 3 were all deprecated on January 21, 2025 and retired on July 21, 2025, so none of those IDs works on the Claude API.

- Claude 2 (`claude-2.0`) is replaced by `claude-opus-4-8`.
- Claude 2.1 (`claude-2.1`) is also replaced by `claude-opus-4-8`.
- Claude Sonnet 3 (`claude-3-sonnet-20240229`) is replaced by `claude-sonnet-5-5`.

Another active model is an acceptable target too, but Claude Opus 4.8 and Claude Sonnet 5.5 are the named ones.